**Item types in `incomplete_content`**

The `incomplete_content` array of Claude's beta Messages API holds a block that did not finish before the response stopped. Its items have one of five types. `incomplete_text` has `text` and `citations`, and `incomplete_thinking` has `thinking`. The other three are `incomplete_tool_use`, `incomplete_server_tool_use` and `incomplete_mcp_tool_use`, each with `name`, `tool_use_id` and `partial_json`. The MCP type adds `server_name`. `partial_json` is the input so far, and it can be empty or invalid JSON.

```json
{
  "type": "incomplete_thinking",
  "thinking": "..."
}
```